Diego, a mobile developer, has started running several AI agents in parallel. He enjoys building more than he has in years, yet he ends each day drained and wonders whether he is doing something wrong.

Both halves of his experience came up in Anthropic's Office Hours interview with DoorDash. Boris Cherny, creator of Claude Code, said "this is just the most fun I've ever had coding," explaining that he always cared most about the result and can now prototype and iterate really fast. He said he hears the same from leaders over and over.

Cherny then named the other side: with all these agents running, a person is constantly context switching. He called it hard, and a different way of working. DoorDash co-founder and CTO Andy Fang agreed, saying "I think it's very mentally taxing at times."